The Usage page in Claude's Settings shows the expiration dates of a subscriber's usage credits, the pay-as-you-go credits that cover use beyond the included limits of a Pro, Max, or Ultra plan. Anthropic also emails the subscriber before purchased credits expire. Unused credits are removed from the balance at expiration.